**Capping spend versus changing other gateway settings**

Putting a spend cap on one developer or a whole group is possible with the Claude apps gateway, and it is the single task with an admin interface. To use that interface, a person needs Claude Desktop 4.23118.0 or later connected to the gateway and membership in `admin.admin_groups`. Anything else, such as upstream failover or telemetry destinations for Claude Code traffic, is changed by editing the configuration file and redeploying. That file is `gateway.yaml`.